# Who holds the loop? Two ways to pair Claude models

An agent works in a loop: it reads its context, acts, and reads the result. When two Claude models share a workload on Claude Platform, one of them has to own that loop, and the choice of owner gives the two strategies their names.

In the **advisor** strategy, the smaller model owns the loop. That model is called the executor. It carries out the turns itself and escalates on demand, and the frontier model is consulted for plans and corrections. In the **orchestrator** strategy, ownership is reversed: the frontier model runs the loop, plans the job, dispatches the bulk work to other models, and synthesizes what comes back.

Ownership also determines what drives the bill for the expensive model. An advisor is paid when it is called, so frontier spend follows how often the executor gets stuck. An orchestrator is paid for management, so frontier spend follows how difficult the pieces are to coordinate.

Each arrangement fits a different shape of work. A coding agent that takes many turns between a few real decisions is doing serial work that is hard only in spots, and that is the advisor's case. Work that spreads across genuinely independent files, documents or cases is the orchestrator's case, especially when there is more of it than one context window holds.

A developer can reach the advisor strategy from three places. With the Claude API, the advisor tool, which is a beta feature, is added to the request. On Claude Managed Agents, the session is given an advisor. Claude Code can also escalate hard decisions with the advisor tool.